How does a Java chat backend notice that Claude declined to answer? It checks why the Claude API response stopped. In the Claude Java SDK, a refused request has a stop reason equal to `Optional.of(StopReason.REFUSAL)`, so the constant must be wrapped in an `Optional` before it is compared with `response.stopReason()`. A response that matches carries structured data about the refusal, available from `response.stopDetails()`.

```java
boolean refused = Optional.of(StopReason.REFUSAL).equals(response.stopReason());
```